**Observe, refine, test: the loop for a Skill that already exists**

Observe-refine-test names the repeating loop for improving an existing Agent Skill. To observe, give actual tasks, not test scenarios, to Claude B (a Claude instance with the Skill loaded) and note where it struggles, succeeds or makes unexpected choices. To refine, share the current `SKILL.md` and those observations with Claude A (the instance that helps improve the Skill), review its recommendations and apply the changes. To test, run Claude B again on similar requests. The loop repeats as new scenarios come up.